The Optimization Function Selection skill, part of the bio-research plugin in Anthropic's knowledge-work-plugins repository, has a one-line core principle: "Pick the right optimization function." An optimization function here is the set of metrics by which a project is judged, and the principle means that different types of projects should be evaluated by different metrics. The skill's key insight is that "value is in the eye of a belief system", so a scientist must state the value creation framework explicitly and lead with it.